**Q: I'm on the Free plan. Do I have to upgrade before I can hook my own MCP server up to Claude?**

No. Custom connectors, which link Claude to a remote Model Context Protocol (MCP) server hosted on the internet, are available on the Free, Pro, Max, Ultra, Team, and Enterprise plans. You can use them in Claude, in Cowork, and in Claude Desktop.

The Free plan has one restriction: a Free user is limited to a single custom connector. If you have one server in mind, such as your project tracker's remote MCP server, your current plan covers it. Wanting a second custom connector alongside the first is the point where the Free limit gets in your way.